**Ordering Claude API error clauses in PHP and Ruby**

To treat a 404 and a 429 separately and still handle other error statuses, PHP and Ruby code for the Claude API uses three clauses, narrowest first. Ruby rescues `Anthropic::Errors::NotFoundError`, then `Anthropic::Errors::RateLimitError`, and finally the base class `Anthropic::Errors::APIStatusError`. PHP arrives at the base class `APIStatusException` by the same route:

```php
use Anthropic\Core\Exceptions\NotFoundException;
use Anthropic\Core\Exceptions\RateLimitException;
use Anthropic\Core\Exceptions\APIStatusException;

try {
    // Claude API call
} catch (NotFoundException $e) {
    // 404
} catch (RateLimitException $e) {
    // 429
} catch (APIStatusException $e) {
    // other status errors
}
```